**We've moved our agent from a token we supplied ourselves to a `wag` credential. I was going to archive the old credential and call it done. Good enough?**

Archiving falls short, because it can leave the secret stored. In self-hosted Claude Managed Agents, when a `wag` credential for workload authorization grants (beta) takes over from another vault credential, clean up the old one in two places.

Wait until nothing uses the earlier secret, then revoke it at the place that issued it. Also delete its credential from the vault, choosing deletion over archiving. Be careful to target the old credential only: the new `wag` credential and its vault should stay in place.